**Sending version, beta and workspace values with a session stream request**

A client that opens the event stream of a Managed Agents session in the Claude API can attach version, beta and workspace values, and each one travels in its own optional request header. The version string goes in `anthropic-version`, an array of `AnthropicBeta` values goes in `anthropic-beta`, and the workspace string goes in `anthropic-workspace-id`. These headers apply to `GET /v1/sessions/{session_id}/events/stream`, the Stream Events endpoint, which is part of the beta API.